A beekeeping advisor has just received a summary of a very long stored conversation and must resume from it. What goes in the next request?

For a message thread using threshold compaction (beta; Claude API, Claude Platform on AWS, Claude in Microsoft Foundry), send a create request with `system`, any `tools`, the edit, and the same headers, `message-threads-2026-08-12` and `compact-2026-01-12`:

```json
{
  "model": "claude-opus-5-6",
  "max_tokens": 16000,
  "system": "You advise hobby beekeepers.",
  "thread": { "type": "create" },
  "context_management": {
    "edits": [{ "type": "compact_20260112", "pause_after_compaction": true }]
  },
  "messages": [
    {
      "role": "assistant",
      "content": [{ "type": "compaction", "content": "[summary text]" }]
    }
  ]
}
```

The opening message is an `assistant` message holding the `compaction` block and nothing else. Drop the response's other blocks and all earlier messages. Confirm first that the block's `content` isn't `null`. With async tools, the new thread can't take results from a call still running.